Diego leads support operations at a bicycle retailer and has one afternoon to add a self-running helper to his team's Claude Code plugin. He wonders which parts deserve most of that time.

The agent-development skill in the plugin-dev toolkit advises focusing on two things when building an agent for a plugin: clear triggering conditions and comprehensive system prompts, so that the agent can operate autonomously. An agent handles complex, multi-step tasks independently. Its triggering conditions say when it should be dispatched, and its system prompt defines its behavior.

For the first, Diego writes a `description` with specific conditions ("Use this agent when...") and 2-4 trigger scenarios in prose. For the second, he writes in second person, is specific about responsibilities, gives a step-by-step process, defines the output format, includes quality standards, addresses edge cases, and stays under 10,000 characters.